A high school history teacher receives an AI-written analysis of how his classes did on a unit test and is about to forward it to his department as is. One claim about his third-period class doesn't match what he saw in the room. The Claude Academy course AI Fluency for K-12 Educators names the step he nearly skipped: Diligence, which means verifying, attributing and owning the final product. In practice it has three parts. The educator checks the AI output against what they know, is transparent about AI's role, and stands behind the result. So the teacher compares the analysis with his own knowledge of the classes, corrects the mismatch, tells colleagues that AI helped produce it, and shares only what he is prepared to answer for.